A running coach has two short videos that each ask viewers to comment a word to receive a training plan. Both have been live for a while. One seems to bring sign-ups and the other does not, and he cannot tell where people drop off.

The Saypage plugin for Claude includes `funnel-review`, a skill that reviews and optimizes keyword funnels that are already running. A keyword funnel is the path from an Instagram Reel through a keyword comment and a DM to a page. According to the plugin's marketplace listing, the skill follows each funnel from the Reel's views to comments, DM taps, links sent, page visits and the sales the user reports. The sales figures therefore come from the coach himself. The skill also compares funnels with each other, so he can set his two side by side.